**Finding the signature headers behind a proxy**

A proxy in front of your AI security server, the HTTPS service that answers Inference hooks requests for a Claude Enterprise organization, may change the letter case of header names. An exact-case lookup can then miss headers that Anthropic sent in lowercase. Ignoring case during lookup avoids the problem, for example in Python with a dict of request headers:

```python
lowercased = {name.lower(): value for name, value in headers.items()}
```

Verification needs three entries from the result: `webhook-id`, `webhook-timestamp` and `webhook-signature`. Together they carry the request signing, which follows the Standard Webhooks specification.